**Seeing scheduled wakeups from a Claude Code Stop hook**

Wakeups scheduled for a session through `/loop`, `ScheduleWakeup`, or `CronCreate` are visible to a hook on Claude Code's `Stop` event, which fires when the main agent finishes responding. For every wakeup, the hook learns its `id`, its cron expression in `schedule` (for example `0 9 * * 1-5`), and the `prompt` sent at fire time, clipped at 1000 characters with `… [+N chars]`. A one-shot wakeup has `recurring` set to `false`, while one that fires again on each match has `true`. The array holding them is `session_crons`.

```bash
INPUT=$(cat)
echo "$INPUT" | jq -r '.session_crons[].schedule'
```